**State the value you want, even if it is the default**

Clearing a line feels like the natural way to undo a nested setting in a Claude Managed Agents file, but it works only for `metadata` keys. For other keys inside a field, neither removal nor an empty `{}` should be used. Keep the key and give it the entire intended value, as in `default_config: {permission_policy: {type: auto}}` when `auto` is the policy wanted on a toolset. That is how nested keys are changed or reset under `ant apply`, the Anthropic CLI's sync command (2.18.0 or later).